Browser sign-in for the Claude for Government Admin Console and account pages changed in release 2026.12.02.1, with two one-time effects. Anyone who had an older browser session had to sign in again once after the release. A tenant administrator who had switched to another organization had to select that organization again, also once.